# Worked example: a Server Card that has drifted from its server

A developer connects the MCP Inspector web client (2.21.0 or later) to `https://eu.example.com/mcp` over Streamable HTTP. The server publishes a Server Card, the static JSON document that describes a remote MCP server ahead of any connection. Its one remote has the templated URL `https://{region}.example.com/mcp`, and its `version` is `1.2.0`, although the running server now reports `1.3.0`.

In **Connection Info**, **Server Card** begins with a table of differences from the live connection. Three comparisons fill it.

**Server info.** The card's `name`, `version`, `title`, `websiteUrl`, `description` and `icons` are checked against the server's `serverInfo`. Here `version` differs, and `1.3.0` is the value to believe, because the live value is authoritative. A modern-era server is allowed to omit `serverInfo`. Had this one done so, the six fields would read "Not compared, not reported by the server" and would receive no grade.

**Protocol versions.** The card's `supportedProtocolVersions` is compared with a value that depends on the protocol era of the connection. On a modern connection it is the `supportedVersions` returned by `server/discover`; on a legacy connection it is the negotiated version.

**The remote.** A remote matches when its URL, with the `{var}` templates filled, equals the connected URL. With `region` set to `eu`, this one matches, so the Inspector compares it on transport type. A card with no matching remote would get a separate entry in the table for that.

Below the table, the developer can read the card's source, name, title, version, description, remotes and extensions info, then correct `version` in the published card.